Backstage at a regional theater, a stage-management assistant works from material with three rhythms. Its tool definitions are fixed, the call sheet is replaced each morning, and the crew's conversation changes with every message. The developer wants each layer reusable on its own schedule.

Automatic prompt caching on the Claude API, enabled by a top-level `cache_control` field, places exactly one breakpoint, so it cannot mark several stability boundaries (points where slower-changing content gives way to faster-changing content). Explicit `cache_control` markers on content blocks can, with up to 4 slots per request. The prompt renders as `tools`, then `system`, then `messages`, and a marker on a system block also covers the tools before it:

```json
"system": [
  {"type": "text", "text": "<fixed instructions>", "cache_control": {"type": "ephemeral"}},
  {"type": "text", "text": "<today's call sheet>", "cache_control": {"type": "ephemeral"}}
]
```

A further marker on the latest turn's last block covers the conversation.